Compare two Claude API requests: one asks for a one-word label on a support ticket, and the other asks Claude to fix a bug in a program. The label, like a simple lookup, has little to gain from reasoning in advance, and Claude does little of it. The coding request depends on steps, as math, analysis, and agent work also do. Step-dependent work is where the thinking feature gives the most help.